A consultant setting up code scanning for a client's online bookstore has created an AWS role for the pipeline and now faces an empty permissions box. She wants to know exactly what to grant and nothing beyond it.

When the Claude Security plugin's GitHub Action runs on Amazon Bedrock, its IAM role gets only one policy. That policy allows two actions, `bedrock:InvokeModel` and `bedrock:InvokeModelWithResponseStream`, on four resource patterns covering Claude inference profiles and foundation models:

```json
{
  "Version": "2012-10-17",
  "Statement": [
    {
      "Effect": "Allow",
      "Action": ["bedrock:InvokeModel", "bedrock:InvokeModelWithResponseStream"],
      "Resource": [
        "arn:aws:bedrock:*:*:inference-profile/us.anthropic.claude-*",
        "arn:aws:bedrock:*:*:inference-profile/global.anthropic.claude-*",
        "arn:aws:bedrock:*::foundation-model/anthropic.claude-*",
        "arn:aws:bedrock:::foundation-model/anthropic.claude-*"
      ]
    }
  ]
}
```

She attaches nothing else to the role. If the client used a region whose prefix is not `us.`, she would change that prefix in the policy as well.